**In the Python SDK I set `compaction={"type": "summarize"}`. Do I need to opt in to anything else?**

Yes. Compaction and preserved thinking is a beta feature that keeps thinking blocks valid in turns kept after an API-written summary, and its Messages API requests require the beta header `compact-2026-09-04`. The Python SDK takes the header in `betas`:

```python
import anthropic

client = anthropic.Anthropic()
history = [
    {"role": "user", "content": "Name a good starter houseplant."},
    {"role": "assistant", "content": "A pothos is hard to kill."},
]
summary = client.beta.messages.create(
    model="claude-fable-5-1",
    max_tokens=16000,
    betas=["compact-2026-09-04"],
    messages=history,
    compaction={"type": "summarize"},
)
```

A second header, `thinking-binding-controls-2026-08-01`, is needed as well if you set `thinking.block_binding.prefix_mismatch_behavior`. That setting controls what happens to a thinking block that no longer matches the conversation that produced it.